Effort escalation means running tasks at a lower effort setting first and re-running only the failures at a higher one. Anthropic measured it with Claude Opus 5.5 on its SWE-bench Pro subset of coding problems. Running at `low` first and then at `high` on the failures solved 96.4% to 97.5% across run pairings for about $0.17 USD. Running everything at `high` solved 94.8% to 95.8% for $0.29 USD.